A grant-writing platform splits each application among agent threads for narrative, budget tables and citations. A reconciliation test adds the threads' costs and compares the sum with the session's cost. The test fails, and the developer suspects a missing thread.

No thread has to be missing for the numbers to differ. In Claude Managed Agents, every thread has its own `usage` with a per-thread `list_cost` and `active_seconds`, but per-thread costs do not sum to the session total, for two reasons. The session figure additionally includes session running time, and each figure is rounded independently.

The session-level figure is the authoritative one. It is available in the `session.usage` event and on the session object's `usage` field. The developer should drop the equality test, record the session's `list_cost` as the cost of an application, and use thread figures only to see roughly which part of the work was most expensive.